**Client ID Metadata Document (CIMD) support in Claude Code**

Client ID Metadata Document, abbreviated CIMD and also identified as SEP-991, became supported by Claude Code's MCP OAuth in version 2.1.81, released March 20, 2026. MCP OAuth is the OAuth handling that Claude Code uses with MCP (Model Context Protocol) servers. The update was aimed at servers that do not have Dynamic Client Registration.